# Decision guide: does the Sales Navigator Guide plugin fit the task?

Someone who uses LinkedIn Sales Navigator and is considering the Claude plugin Sales Navigator Guide by Khalid Saidi can check a task against what the plugin's listing states.

**Is the topic in scope?** The listed topics are prospecting, lists, messaging, CRM (customer relationship management) integrations, admin and billing. A question about Sales Navigator billing or a CRM integration falls inside that range, as does one about lists.

**Is the need an explanation?** One part of the plugin, named linkedin-sales-navigator, tells Claude to explain Sales Navigator. The explanations are to rest on notes in which the author paraphrased the product's public help articles.

**Is the need practical help?** The same part directs Claude to assist with three activities. A user working out a prospecting approach can ask for help planning it. A user holding results can share them and ask for an interpretation. A user preparing outreach can ask for help with the draft.

**Does the answer depend on timing?** The description of linkedin-sales-navigator gives the date 2026-11-05 for the material it draws on. That date can be set against the moment the question is being asked.

**Is LinkedIn's exact wording needed?** The plugin's content comes from paraphrased notes on the help articles, so it restates them in the author's words.

**Does the answer have to come from LinkedIn?** Khalid Saidi's guide is independent, and its listing says it has no affiliation with LinkedIn.